A project manager wants words for a difference she sees in automated agents: some react only to the last mistake, and others plan the whole job. Cursor engineer Nate Schmidt offered a pair of terms after his moon-landing test, in which he asked models in a space-flight simulator to build a rocket and land it on the moon. In Anthropic's July 2026 customer story he says: "With Opus, it was doing local reasoning—thinking about what just happened and what's immediately about to happen. With Fable it's global reasoning. It's thinking about the entire mission." In that test, Claude Opus added fuel after running out until its rocket was too heavy, while Claude Fable 5 first flew an orbital mission to collect telemetry and later landed.